`awsCredentialExport` in Claude Code has a time limit of 10 minutes. Claude Code 2.1.332, released on November 25, 2026, changed it to time out after that period. Before this version it had no such limit and could wait forever. Running `claude --version` shows whether the installed version is 2.1.332 or later.